Finding which model a compaction used, or how many tokens it consumed, means looking one level down in a Claude API OpenTelemetry trace. This matters when moving off the OpenTelemetry beta: any query that took those values from `anthropic.compaction` spans needs rewriting. The migrated query reads the model and the token usage from the `anthropic.model_request` spans nested under the compaction span.